**When Claude Code's Default model option stays inside the allowlist**

Under prefix matching, the Default option in Claude Code can resolve to a model that the `availableModels` allowlist doesn't include. Exact matching confines Default to the listed models, provided one or more models or families are named in the list. In that mode, writing `best`, `opusplan` or `default` as entries accomplishes nothing, because Claude Code ignores all three. An administrator selects the mode through `availableModelsMatch` in managed settings, the only place it is honored, on v2.1.283 or newer:

```json
{
  "availableModels": ["sonnet", "haiku"],
  "availableModelsMatch": "exact"
}
```